**Q: When the employment-legal plugin's wage-hour-qa skill works out back pay, will I get only a dollar total, or something I can audit?**

The skill, from Anthropic's claude-for-legal repository, instructs Claude to show its math by printing the formula and the inputs explicitly. Its reason: "A number without the formula is not usable by a wage-and-hour lawyer." The regular rate is the Fair Labor Standards Act figure on which overtime is computed, and the skill's formula for it is:

```
Regular rate    = (straight-time wages + non-discretionary bonuses + other non-excluded comp) ÷ total hours worked
```

The numerator adds non-discretionary bonuses and any other compensation outside the statutory exclusions to straight-time wages, and the denominator is total hours worked.